The settings-approval prompt in Claude Code stopped appearing for one class of settings on July 22, 2026. Starting with version 2.1.218, a benign toggle for a feature or for cost no longer caused the user to be asked for approval. The toggles covered by this change were those that arrived through server-managed settings.